`request_counts` and `results_url` both appear in the example response of the Claude API's Cancel a Message Batch endpoint. The first is an object with five counts: `canceled`, `errored`, `expired`, `processing` and `succeeded`. The second is a URL of the form `https://api.anthropic.com/v1/messages/batches/{message_batch_id}/results`, with the batch's own ID filled in.

```json
"request_counts": {
  "canceled": 10,
  "errored": 30,
  "expired": 10,
  "processing": 100,
  "succeeded": 50
},
"results_url": "https://api.anthropic.com/v1/messages/batches/msgbatch_013Zva2CMHLNnXjNJJKqJ2EF/results"
```